The `tools` array of a Claude API request should keep at least one non-deferred tool, meaning one without `defer_loading: true`. A tool search tool counts toward this. If every tool is deferred, the request returns a 400 unless two conditions hold together: it sends the `inline-tools-2026-09-15` beta header, and `messages` holds a `tool_addition` block. That exception has a price, since the first tool defined by value then costs one full cache miss.